How questions are phrased, how documents are handled and how impeachment material is used all change with the kind of witness being deposed. For that reason, Anthropic's claude-for-legal litigation-legal plugin has Claude sort the witness into one of four categories before any question is drafted: adverse/hostile, friendly/your own, neutral third-party, or corporate representative. The category is called witness posture, and choosing it is Step 1a of the `deposition-prep` skill, headed "branch before drafting questions."